**Which Claude SDK versions send the new memory store beta header on their own?**

*We use several languages against Claude Managed Agents memory stores, and I want to know where the header changed.*

As announced July 2, 2026, these versions send `agent-memory-2026-07-22` in place of `managed-agents-2026-04-01` on all memory store calls:

| SDK | Version |
|---|---|
| Python | 0.116.0 |
| TypeScript | 0.110.0 |
| Go | 1.56.0 |
| Java | 2.48.0 |
| Ruby | 1.55.0 |
| PHP | 0.36.0 |
| C# | 12.35.0 |
| CLI | 1.16.0 |

Check any code that sets `betas` explicitly on memory store calls. It should replace the old value with the new one, because sending both returns a `400` error.